**Two Ways to Send a Message in Zoom Team Chat**

Zoom Team Chat can be reached programmatically through two separate interfaces, the Team Chat API and the Chatbot API. The Zoom Plugin, a Claude plugin for planning, building and debugging Zoom integrations, is kept at `partner-built/zoom-plugin` in Anthropic's knowledge-work-plugins GitHub repository. Its team-chat skill contains an API Selection Guide, which tells developers to settle on one of the two APIs before they write any code.

The first difference between them is who appears to be speaking. An application that uses the Team Chat API acts on behalf of an authenticated user, and what it posts shows up in Team Chat as though that person had sent it manually. An application that uses the Chatbot API speaks as a bot. Its messages appear from the bot, they can carry buttons, forms, dropdowns and images, and the bot can handle user interactions through webhooks.

The guide turns this difference into two integration types, each a fixed chain of API, credentials and endpoint:

- **User type:** Team Chat API, User OAuth, `/v2/chat/users/...`
- **Bot type:** Chatbot API, Client Credentials, `/v2/im/chat/messages`

The links of one chain are not meant to be combined with those of the other. According to the guide, most implementation issues arise when user-type authentication is paired with bot-type endpoints, or when bot-type authentication is paired with user-type endpoints.